A data team lead halted a session by mistake just as its sandbox was being built. He has two questions: did the agent get to run anyway, and what comes back if he undoes the halt? The openshell-policy reference in anthropics/claude-quickstarts, which runs Claude Managed Agents tools in NVIDIA OpenShell sandboxes, answers both.

Its dispatcher checks for a stop again just before the worker starts, so a stop recorded while a sandbox is being made still keeps that worker from running.

To lift the stop, he runs `agentpolicy resume` with the same scope the stop had. Resuming does not restore everything. A stop replaces a running sandbox's network rules with none, and a sandbox left without the base rules is replaced rather than reused. The session's own grants (the extra access approved for it) and its `/workspace` are then gone.